Preparation for revoking Claude's tools in a Slack channel starts with seeing every place where the Claude Tag Bundle (the named set of access) is attached. The check serves two purposes: it shows whether another attachment, such as one on the workspace, still grants the access, and it gives the ID of the attachment to remove. That attachment is the Bundle target, whose ID looks like `btgt_...`. In the beta Claude Tag API for Claude Enterprise organizations, the detach request sends it together with the Bundle's `capp_...` ID.